Before running anything that creates cloud resources, a cautious team lead wants to know where each piece is defined and whether he gets a chance to say no. In the docker-memory demo of Anthropic's claude-quickstarts repository, `ant apply` reads one file per resource, shows the plan, and creates all three resources only once he approves.

The agent comes from `agents/memory-demo.md`. Its frontmatter is the agent's configuration, and its prose is the system prompt. The self-hosted environment comes from `environments/self-hosted.yaml`. The memory store, which holds what the agent remembers across sessions, comes from `memory_stores/user-preferences.yaml`. If he wants to read the instructions the agent will follow, he opens the Markdown file and reads the text below the frontmatter, then runs `ant apply .` from the demo's directory.